Staff at an architecture-software company rely on a home-built assistant that drafts release notes and answers questions about their codebase. No customer ever touches it. It runs on Claude Models on Google Cloud (Anthropic managed), and the tooling lead wants Anthropic's safeguards on it. She remembers a portal in the Claude Console and plans to start there.

The portal is the wrong entry for this case. Her goal is to use Enterprise Frontier Safeguards (EFS) for the company's own team, in an internal organization. On Claude Models on Google Cloud (Anthropic managed), and equally on Claude Platform on AWS, that goes through the Anthropic account team instead of the Verification Portal.

She therefore contacts the account team about EFS for the internal organization. On these two platforms, the portal is where an admin accepts the terms when setting up to offer EFS to customers.